**What is EULER in the Claude marketplace?**

EULER is a plugin listed in the Claude marketplace for people who run or take part in a partner program. Its listing sums it up in one line: "Manage your partner program and access your Partner Data Lake with Claude." So the plugin covers two jobs. The first is managing the partner program itself, and the second is reaching the data held in the Partner Data Lake, both from within Claude. The listing includes an "Add to Claude" link and names the tools that the plugin exposes, among them `partners`, `manage_deals`, `referrals` and `commissions`.